**Claude Code sounds very sure of its changes, and they usually look fine. As an experienced dev short on time, can I just commit what it gives me?**

A confident tone isn't evidence, because Claude can be confidently wrong. Two checks are recommended when you work with Claude Code. Review the diff, the actual set of changes, before you commit it. And verify any change that touches a critical path in your system.

A useful mental model is to treat Claude Code like a sharp junior developer rather than an oracle: capable of good work, and still subject to your review. To focus that review, you can ask "look at my working diff and tell me what looks risky", then read the diff yourself.